**Zero data retention, usage metrics and group settings for Claude Code**

For a Claude Enterprise organization, the Compliance API's Get effective organization settings response states if zero data retention covers Claude Code. The answer is given at the organization level, in the boolean `claude_enterprise_claude_code_zero_data_retention_enabled`, and a retention setting on an individual workspace is not reflected. Whether Claude Code submits usage metrics to feed the organization's analytics (admin label "Claude Code analytics") is found in `claude_code_metrics_logging_enabled`. Whether managed settings are defined per group of members, rather than once for the whole organization, is found in `claude_code_managed_settings_group_based`.